Gunnar, a release engineer, added a step that puts his company's signature on every executable and library in the installer. Since then, the embedded Zoom feature refuses to run and reports 105035.

According to the Zoom plugin's troubleshooting guide for the Zoom Windows Meeting SDK v6.7.2.26830, error code `105035` is a file signing error. Its root cause is re-signing protected SDK files or adding new signatures to them, which is what Gunnar's sign-everything step does.

The fix is to skip signing those protected files during the build and deployment process; `CptHost.exe` and `zzhost.dll` are two of them. Gunnar needs to exclude the protected files from his signing step and rebuild. Should 105035 persist when nothing has been re-signed, the guide directs developers to the Zoom Developer Forum at devforum.zoom.us.